**Q: I administer an Enterprise workspace. My understanding is that Claude Whiteboards, Claude Sheets, and Claude Data all came switched on for us. Is that so?**

No, that describes Team plans, where all three are on by default. Anthropic's November 10, 2026 announcement set different defaults for Enterprise plans. There, Claude Whiteboards and Claude Sheets are off by default, and Claude Data was set to turn on by default on November 20, 2026. These defaults are adjustable on both plans: admins can change them anytime in Organization settings > Artifacts.